**Auth flow keys for brokered inference sign-in**

Four keys in Claude Desktop on 3P turn on Microsoft Entra ID sign-in through the OS identity broker (the native Microsoft sign-in component of Windows and macOS). Each takes the value `broker`:

- `inferenceFoundryAuthFlow`: Microsoft Foundry inference provider
- `inferenceGatewayOidcAuthFlow`: LLM gateway single sign-on
- `inferenceVertexWorkforceAuthFlow`: Workforce Identity sign-in for Google Cloud's Agent Platform
- `inferenceIdpAuthFlow`: Amazon Bedrock identity provider sign-in (through a proxy)

The last three can use the broker only when the identity provider is Microsoft Entra ID. Brokered sign-in for all four works with commercial and Microsoft 365 GCC tenants only.